When a Java application needs the file that a skill produced through the Claude API, it calls `client.files().download(fileId)` with that file's id. The request that runs the skill is written with `SkillParams`, `ContainerParams` and the code execution tool type `CodeExecutionTool20260521`. Those types are the Java SDK's key types for Agent Skills, and the feature does not need the beta endpoint `client.beta().messages()`.